Someone building a code review bot on the Claude API has a slow test tool and a fast listing tool. He hunts for a flag that marks the slow one as a background job.

Anthropic's async tool loop tutorial uses no such flag. Async tools let a slow call run in the background, yet both tools are ordinary definitions with `name`, `description`, and `input_schema`. The loop runs `run_tests` in the background and answers `list_packages` right away. The wait tool goes last in the same list, shown here in Python:

```python
tools = [
    {
        "name": "run_tests",
        "description": "Run the test suite of one package. A run takes minutes.",
        "input_schema": {
            "type": "object",
            "properties": {
                "package": {"type": "string", "description": "The name of the package"}
            },
            "required": ["package"],
        },
    },
    {
        "name": "list_packages",
        "description": "List the packages in the repository.",
        "input_schema": {"type": "object", "properties": {}},
    },
    {"type": "wait_20261101", "name": "wait", "max_wait_seconds": 600},
]
```